**Were these hours measured, or posted from the standard?**

Hours booked against a production operation may have been posted from a standard time and never measured on the floor. The question matters in the Claude for Manufacturing plugin because its `quote-build` skill derives machine hours from routings and operation actuals. To test for it, the plugin's `data-consolidate` skill has Claude go through every operation actuals row in code after joining the data. The `join-keys.md` reference calls this test the backflush check.